**`ad-creator` in the QuickDesign CLI: concepts, analyze, generate**

`ad-creator` is the QuickDesign CLI's command group for Smart Ad Creator, the feature that turns a product URL into an ad. `concepts` lists the available concept slugs, with `--human` for pretty-printed output. `analyze <product-url>` extracts the product name, images, features and audience. `generate` starts an asynchronous job for a single concept, and accepts optional `--brand-kit`, `--wait` and `-o path` flags.

```
quickdesign ad-creator concepts [--human]
quickdesign ad-creator analyze <product-url>
quickdesign ad-creator generate --product-url --concept <slug> [--brand-kit] [--wait] [-o path]
```